Before briefing a client, a management consultant wants two kinds of testimony about AI in finance: where a model developer thinks the field is heading, and what adopting firms have experienced.

The on-demand claude.com webinar "Advancing Claude for Financial Services" offers both. Anthropic's leadership gives perspectives on the future of AI in financial services, and its featured speakers are Nicholas Lin, Head of Product for Financial Services, and Eleanor Dorfman, Head of Industries.

Executives at financial institutions and Anthropic partners share their AI adoption experiences. The featured speakers from outside Anthropic are Cristina Pieretti, GM & Head of Digital Content & Innovation at Moody's; Endri Mani, Managing Director & Head of Commercial Innovation at RBC Capital Markets; Andrew Leventhal, Principal Applied AI at The Carlyle Group; and Josh Street, Chief Information Officer at Amwins.